Some organizations want to describe how Claude should behave for every developer who uses Claude Code, in addition to locking down tools with managed settings keys such as `permissions.deny`. That kind of direction works as behavioral guidance, and the client does not enforce it as a rule. An administrator delivers it by deploying a file at the managed policy path, known as the managed policy CLAUDE.md.